**Q: I just installed the ip-legal plugin and haven't filled anything in. If I run the infringement triage now, what am I offered?**

An unconfigured practice profile still contains `[PLACEHOLDER]` text, and the `infringement-triage` skill in Anthropic's claude-for-legal repository tells Claude to respond to that with two choices. The first is to run `/ip-legal:cold-start-interview`, described as taking 2 minutes, which configures the profile so the triage can be tailored to your posture, jurisdictions and approval chain. The second is to say "provisional", which runs the triage against generic defaults and tags every output `[PROVISIONAL — configure your profile for tailored output]`, so you can see what the skill does before committing to setup.